A travel-itinerary planner tries to be clever on every turn. It switches models depending on the question, drops tools that look irrelevant, adjusts request settings, and corrects typos in the traveller's earlier messages. Replies are sometimes quick to start and sometimes slow, although prompt caching is enabled on its Claude API calls.

Each of those habits can restart the prompt cache. A change to the model, the tools or a request setting can do it, and so can an edit to anything already sent. A call that cannot read the cached prefix (the earlier, unchanged part of the prompt) loses the drop in time to first token that caching provides.

The fix has two parts. The planner holds its configuration steady during a conversation, making edits to `system` or `tools` between conversations. It also keeps history append-only, adding new messages at the end and leaving earlier ones untouched.